A Claude Code routine triggered by a schedule or by GitHub events will go on launching sessions after the person who owns it is signed out of Claude. Cloud sessions already running also carry on, whether Anthropic's infrastructure or a self-hosted environment hosts them, although work under way at that moment, or started shortly afterward, can fail. Neither of a Claude Enterprise organization's two sign-out routes ends these sessions or routines: not the **Sign out everywhere** action, and not the beta Admin API call `POST /v1/organizations/users/{user_id}/sign_out`.